A layout can be judged before any backend route is wired up or the real app is changed. An example prompt to Claude shows how: "Before wiring anything up, make a single HTML file mocking the new editor toolbar with fake data. I want to react to the layout before you touch the real app." A related prompt asks for 4 wildly different design directions on an HTML page. Both come from "A field guide to Claude Fable 5" (July 6, 2026), whose author requests several design approaches when work like visual design is hard to put into words.